Companies on AWS that want the full Claude Platform experience have an option that Anthropic considers a good match for them, with every native Claude API feature from day one. The condition to note is that Anthropic runs the service and data is processed outside the AWS boundary. Anthropic announced it on May 11, 2026 as the first offering of its kind for the company: the Claude Platform on AWS.